Real problems that the traditional tech-founder pipeline never prioritized, and perhaps did not even notice, get solved when people without engineering backgrounds join the pool of founders. Anthropic makes this argument and ties it to the radically different lived experiences such people bring. For that reason, unblocking non-technical founders with subject matter expertise is singled out as the most revolutionary result of AI as central infrastructure in "The founder's playbook: Building an AI-native startup."